**Quickest way to prove that Anthropic Python SDK tracing works locally? No backend connected yet.**

Print the spans to your console. Register an OpenTelemetry tracer provider (the object that creates spans and passes them to an exporter) with a console exporter, then make a normal call:

```python
from anthropic import Anthropic
from opentelemetry import trace
from opentelemetry.sdk.trace import TracerProvider
from opentelemetry.sdk.trace.export import ConsoleSpanExporter, SimpleSpanProcessor

provider = TracerProvider()
provider.add_span_processor(SimpleSpanProcessor(ConsoleSpanExporter()))
trace.set_tracer_provider(provider)

client = Anthropic()
message = client.messages.create(
    model="claude-opus-5-6",
    max_tokens=1024,
    messages=[{"role": "user", "content": "Name a prime number."}],
)
print(message.content)
```

The client is a plain `Anthropic()` with no tracing arguments. That single request produces one span in the console, named `anthropic.messages.create`. If your application doesn't have the OpenTelemetry SDK yet, run `pip install opentelemetry-sdk` first.